**`image-cache/<session>/` in Claude Code**

`~/.claude/image-cache/<session>/` is where Claude Code v2.1.274 and earlier saved attached images. Newer versions put pasted and attached images in a per-session `images/` directory inside the temp directory that the `CLAUDE_CODE_TMPDIR` variable controls. The cleanup sweep, which normally deletes files only once they pass the `cleanupPeriodDays` age, treats `image-cache/` differently: it removes directories left over from other sessions without waiting for that cutoff.